**Keeping confidential context from resurfacing elsewhere**

A reasonable worry about an assistant that remembers things is that a detail from a sensitive conversation might turn up later in another team's channel. Claude Tag prevents this through where it stores what it learns. Anything learned in a private channel goes into that channel's own notes and is never added to workspace notes, the notes Claude saves in public channels. The confidential material therefore remains with the private channel's members.